**Q: When two customers want different quality clauses on one part, I'd have thought combining everything into the strictest list was the safe move. Does Claude for Manufacturing see it that way?**

It does not. The plugin's supplier-quote-request skill holds that merging customers' clause sets fails in both directions. Taking the union, as you suggest, quotes the most expensive requirements onto every unit, so the price is wrong and the plant "loses money quietly forever." Taking the intersection, keeping only the clauses the customers share, means sourcing parts that cannot legally ship to the stricter customer, which the skill calls "a nonconformance you have manufactured on purpose." Since both outcomes are bad, Claude is told to show the variation and leave the decision to the buyer.